**Letter case in the canonical MCP server URI**

The canonical URI of a Model Context Protocol (MCP) server, the value clients send in the OAuth `resource` parameter, writes its scheme and host in lowercase, as in `https://mcp.example.com`. The MCP authorization specification, version 2026-07-28, pairs that form with tolerance on input: implementations SHOULD accept uppercase scheme and host components as well, for robustness and interoperability.